The `root-cause-capa` skill in Claude for Manufacturing tells Claude to keep reporting what is known even when unverified timestamps block a correlation. In its illustrative example, lot clustering holds regardless of timing: all 14 failures trace to LOT-77219 and none to LOT-77188, an analysis that does not depend on the clocks. The skill's time-alignment reference considers such an answer more useful than a correlation, because it says which conclusions survive and which do not.